During an incident at a property management company, a support lead hot-fixes the tenant assistant's prompt in the Claude Console. On Monday a developer pushes an unrelated change from the repository and gets stopped: the plan closes with `This plan cannot be applied:` plus a reason, and the command exits with `refusing to apply`.

That is how `ant apply`, the CLI command (version 1.30.0 or later) that manages Claude API resources from files, responds when a managed resource has been edited, archived, or deleted somewhere other than its files.

To proceed, the developer passes `--force`:

```bash
ant apply --force
```

For an edited resource, the flag overwrites the outside edit with the file's contents. For one that was archived or deleted, it creates a replacement. Since the hot-fix would be lost, the developer first copies it into the agent file if it should stay.